Which of two models should power a spreadsheet-cleanup agent on the Claude API? The comparison looks decisive until a developer checks how it was built. The expected results sit in the same folder that the agent browses, and they were originally produced by one of the two contenders.

Each discovery is a top-severity eval defect. The first is reachable ground truth: the system under test can get at the correct answers. The second is gold, meaning the reference answers, derived from a model under comparison. An audit of a Claude API eval treats both as likely to make the results actively misleading, which is worse than merely noisy. The developer's report therefore opens with these two findings. Each one states what was observed, why it might matter and one concrete change, with the file or transcript line as evidence.